An administrator who wants Claude Desktop to carry an organization banner sets it through managed configuration, the settings deployed to devices by plist or registry. The setting arrived on 2026-05-12 with Claude Desktop v1.7196.0. Its value is an object, not a plain string or a boolean, and the MDM key that holds it is named `banner`.